Two divisions of an airline have separate Slack workspaces and share one crew-scheduling channel. The organization-wide default keeps Claude off, and the cargo division never touched the switch, yet a developer's report lists Claude as on for cargo's copy of the channel.

The Claude Tag API (beta, Claude Enterprise organizations only) has a rule for a channel that is also set up under another workspace of its Slack Enterprise Grid. When neither the channel nor its own workspace sets `enabled`, a `true` stored for that channel under the other workspace overrides the Slack defaults. `enabled` is the only setting inherited this way.

A `GET` request with `include_inherited=true` returns that `true`. The report should carry a caveat: in channels shared across workspaces, Claude might follow the Slack defaults alone, and no API response reveals when it does.